`syncPhoneDevice`, `rebootPhoneDevice` and `ListSmartphones` are three operation IDs under the Phone Devices tag of the Zoom Phone API. The first syncs deskphones through a POST request with no device ID in the path. The second reboots one desk phone, named by `deviceId`, also through POST. The third lists smartphones with a GET request on a path of its own. All three are recorded in the Zoom plugin's Phone reference in Anthropic's knowledge-work-plugins repository.

```
POST /phone/devices/sync
POST /phone/devices/{deviceId}/reboot
GET  /phone/smartphones
```